# Worked example: granting $500 a month and reading back the limit

An administrator of a USD-billed organization decides to accept a member's pending request for more spend, using the Claude Admin API's Approve Spend Limit Increase Request endpoint. Amounts are strings in cents, so $500.00 becomes `"50000"`. With the request's ID in an environment variable, the call is:

```bash
curl https://api.anthropic.com/v1/organizations/spend_limit_increase_requests/$SPEND_LIMIT_INCREASE_REQUEST_ID/approve \
    -H 'Content-Type: application/json' \
    -H 'anthropic-version: 2026-10-21' \
    -H "Authorization: Bearer $ANTHROPIC_API_KEY" \
    -d '{"amount": "50000", "period": "monthly"}'
```

Two nested objects in the reply answer different questions.

**What is configured?** The administrator opens `spend_limit`, an object of type `"spend_limit"`. Its `amount`, `currency` and `period` give the cap, and a `scope` of `{"type": "user", "user_id": "user_..."}` shows that the cap is per-user. The remaining fields are `id`, `is_enabled`, `created_at`, `updated_at` and `auto_raise`.

**What is in effect, and how much is used?** That is `spend_summary`, which has `actor`, `amount`, `auto_raise`, `currency`, `period`, `period_to_date_spend`, `scope`, `source` and `spend_limit_id`. A `period_to_date_spend` of `"12050.5"` is 12,050.5 cents, a fractional value in minor units.

**Is a temporary raise attached?** The read-only `auto_raise` is `null` when the limit has no automatic raise, and only a Claude Enterprise member's per-user limit can have one. When present, it has this shape:

```json
{
  "expires_at": "2019-12-27T18:11:19.117Z",
  "reverts_to": {"amount": "50000", "type": "amount"},
  "spend_limit_increase_request_id": "spend_limit_increase_request_id"
}
```

Anthropic reverts the limit some time after `expires_at`. Setting a different amount before the revert ends the raise for good, while setting the same amount leaves it in place.